# Troubleshooting: a Claude Enterprise member has more access than their restricted role allows

**Symptom.** An administrator attached a narrow custom role to a group, yet one of its members can still use a feature, model or connector that the role leaves out.

**Where to look.** Claude Enterprise uses role-based access control: members belong to groups, and roles (permission sets) attach to groups. Access isn't set member by member, so list the member's groups and review the role on each. A custom role can differ from the organization-wide default in four areas:

- capabilities, meaning which features are on, for example Claude Code and Cowork
- model access, meaning which Claude models the group can use
- connector permissions, meaning which connectors the group reaches and whether it can write through them
- admin permissions, for a custom admin role

**Cause 1: the member is on a built-in role.** Those four settings take effect only for members on a custom role. Someone on a built-in role keeps every surface, model and connector that is enabled organization-wide. *Fix:* set the member's role to Custom, by hand or through the identity provider (IdP) role mapping.

**Cause 2: another group grants the access.** A member in several groups gets the union of all their groups' roles. One granting group is enough, and a narrower group cannot remove what a broader one gives. *Fix:* place the restricted members in their own group with its own role, and take them out of the broad group that carries the sensitive permission.

**Before editing the broad group's role.** Changing a role changes access for every member of that group at once, including the people who are meant to have the permission.